**After I send prospects to FINNY from Claude, do I have to leave the chat and open FINNY to find out how far the upload has got?**

No. The FINNY connector for Claude, which lets FINNY users work with their account by asking in plain language, can follow the progress of your recent uploads. After approving a prospect upload, you can ask Claude how it is coming along. The capability is described as covering recent uploads. One of the connector's seven tools is named `get_upload_status`, and it sits alongside `preview_prospect_upload` and `upload_prospects` in the tool list.